A workspace-wide switch to US inference is not available on Claude Models on Google Cloud (Anthropic managed). The allowed geos (all of them) and the default geo (`"global"`) show up read-only in the Claude Console, and workspace geo is likewise not configurable there. Any request that names no geography falls back to global routing. Keeping inference on US-based infrastructure requires `inference_geo: "us"` in every request.